**Prerequisites for a customer's own EFS bucket**

Setting up a customer's own bucket for Enterprise Frontier Safeguards (EFS) on Claude Platform depends on a role, an approval and access. The person doing the setup needs the Organization Admin role. The customer must already be onboarded, and Anthropic must have approved their user profile. Your organization also needs access to EFS. Access to customer-managed keys is a conditional requirement: it applies if you will register the customer's encryption key.